**Claude Sheets and zero data retention (ZDR)**

Claude Sheets, the beta spreadsheet built into Claude, isn't covered by zero data retention. In organizations that have zero data retention (ZDR) for Claude Code, Claude Sheets is available in chat and in Cowork, but the ZDR arrangement doesn't extend to it. It also isn't available in Claude Code. The beta runs on Pro, Max, Ultra, Team, and Enterprise plans, and on Enterprise it's off by default until turned on in Organization settings > Artifacts.